**Learning outcomes of AI Fluency for Scientists (beta)**

AI Fluency for Scientists (beta) on Claude Academy states three abilities that learners should have by the end:

- Getting help with the analysis of sensitive data without sharing the data itself.
- Asking for answers that can be checked, with the code, assumptions and sources shown.
- Handing off a whole workflow, then testing whether the result can be trusted.